# How to submit a first pull request to anthropics/k12-teacher-skills

The GitHub repository anthropics/k12-teacher-skills holds the source code and evaluation framework for the agent skills included with Claude for Teachers. Its CONTRIBUTING.md lays out the route from a local copy to a merged change.

**Set up.** The repository lists no prerequisites. Development setup is a single command:

```
git clone https://github.com/anthropics/k12-teacher-skills
```

**Prepare and open the pull request.** The contribution guide gives six steps:

1. Fork the repository and create a branch from `main`.
2. Make your changes.
3. Add or update tests as appropriate.
4. Update the documentation if the change affects public APIs or user-facing behavior.
5. Run the test suite and confirm that all tests pass.
6. Open a pull request that clearly describes the change and the motivation behind it.

Under its heading on running tests, the guide says: "To test the skill or your changes, load them into Claude."

**Sign the CLA.** A contribution cannot be accepted until its author has signed the Contributor License Agreement (CLA). On your first pull request, the CLA bot posts a prompt, and you sign by replying to the bot's comment. Each contributor does this only once.

**Wait for review.** At least one maintainer must review every pull request before it is merged. The maintainers say that they aim to give initial feedback within a week or two.